**`disableNonessentialServices` and code review status**

`disableNonessentialServices`, a Claude Desktop managed configuration key, took on one more effect in v4.23118.0 (2026-11-05). The release made it also stop the Code tab from reading the status of GitLab merge requests and of Gerrit changes. The change covered only those two services, and GitHub is not affected by it.